**The thinking block in a tool loop**

A thinking block holds Claude's reasoning at the front of an assistant turn when a Claude API request uses extended thinking (`thinking.type` set to `enabled`, with `budget_tokens`). In a tool loop, where code runs a tool and sends the result back, that assistant turn must be returned whole, thinking block first. Code that removes the block gets no error. The API serves the request with thinking off, and the next response arrives without any thinking block.